An engineering manager, Hana, is writing onboarding notes and wants to tell new hires which Claude Code plugins stay current without any setup. Her team installs from Anthropic's official marketplace and from one marketplace added from claude.ai.

Both are covered by the auto-update defaults. Auto-update, which refreshes a marketplace and updates the plugins installed from it after a session starts, is on by default for `claude-plugins-official`, for the other official marketplace names, and for marketplaces added from claude.ai. Two official names are exceptions: `knowledge-work-plugins` and `first-party-plugins` are not on by default. If a new hire installs from either of those two, Hana's notes can tell them to run `/plugin` in a session, open the **Marketplaces** tab, select the marketplace, and turn auto-update on.